**Q: We're setting up Loomi Connect so Claude can reach our Bloomreach accounts. I assume I have to generate an API key and hand it to Claude first?**

No. Loomi Connect, Bloomreach's plugin in the Claude marketplace, needs no separate API keys for Claude. You sign in through Bloomreach SSO (single sign-on), and Claude then works with your Marketing and Search accounts under the permissions your Bloomreach user already holds.

The prerequisite is on the account side: you need a Bloomreach account with Loomi Connect enabled. Having a Bloomreach account is only part of that requirement, so confirm that Loomi Connect is enabled before you try to sign in.